**I saved fullscreen as my renderer, but when I SSH into my Windows box and run Claude Code there, it comes up classic. A colleague sees the same thing with tmux in iTerm2. Why?**

Claude Code picks the classic renderer at startup in two environments: when you're connected over SSH to Claude Code running on Windows, and in iTerm2's `tmux -CC` integration mode. That would explain your colleague's case if they use `-CC`. This rule is checked before the saved `tui` setting, so your setting doesn't apply. It is checked after `CLAUDE_CODE_NO_FLICKER=1`, though, so the variable can start you in fullscreen rendering (a research preview):

```bash
CLAUDE_CODE_NO_FLICKER=1 claude
```